A Claude for Government user who follows steps for adding a skill and can't find **Create a plugin**, **Upload plugin** or **Save plugin** in Claude Desktop may be running an older release. The wording depends on the app version, and the dividing line is 19.39161.0. On any version earlier than that, the options for writing, uploading and saving a skill are named **Create a skill**, **Upload skill** and **Save skill**.